A reply from Claude that describes updating a customer record leaves the record exactly as it was. The same is true of a described email or a described file write, since text output has no side effects by itself. For the change to take place, something has to execute it. In the Claude API, that role falls to a tool: through tool use, Claude requests the operation in structured form, the code runs it, and the result flows back into the conversation.